# Side effects of turning a subagent into a tool

Converting one subagent into a tool also touches text that other tasks and the user can be exposed to. Step 4 of the skill in Anthropic's single-agent-loop-kit contains several rules that limit this spread.

The edit to the main agent's prompt and handoff targets is the one part of the change that every task shares, so it is kept small and each touched line is listed in `change.md`. The subagent is taken out of the list of agents available for handoff and out of every rule naming it, which leaves the tool as the only route in the variant being scored. No more than a sentence is added about when to call the tool, since the tool's description should do most of that work.

That description and the tool's schema carry their own risk. A real id placed there as an example can be quoted to a user by the main agent, so the author describes the format or picks an id that cannot exist.

Text can also leak upward from the subagent. A persona, greetings or a way of addressing the user can end up inside its conclusion, and such lines contradict the notice that it is called by another agent and never speaks to the user. They are removed, the notice can be added from one shared file when the tool makes the call, and the remaining prompt stays as its owner wrote it.

Measurement then looks past the subagent's own tasks. Tasks chaining it with other agents reveal whether the structured result gains or loses against the old free-text summary. For tasks that never used it, "Paths that changed" in the eval comparison shows whether any took a new route; the main agent should not call the tool where it did not delegate before. Input tokens per call are also inspected, because every call of every task pays for the longer prompt and the added tool definition.